**I found `Sessions.Resources.Delete` in the Anthropic Go SDK. Is that how I delete a whole Managed Agents session?**

That method does something narrower. `client.Beta.Sessions.Resources.Delete` detaches one resource, such as an attached file, from a session. Deleting the session itself is done one level up, with `client.Beta.Sessions.Delete`, also in the beta namespace. It takes the context, the session ID as a positional argument, and a `BetaSessionDeleteParams` struct that can be left empty.

```go
_, err = client.Beta.Sessions.Delete(ctx, session.ID, anthropic.BetaSessionDeleteParams{})
if err != nil {
    panic(err)
}
```

The method returns two values. This snippet discards the first with `_` and checks the error.